**The "c to copy" shortcut in Claude Code's `/btw`**

"c to copy" is a keyboard shortcut that Claude Code 2.1.163 added to the `/btw` slash command on June 4, 2026. Pressing `c` places the `/btw` answer on the clipboard as raw markdown. Because the markdown itself is what gets copied, the answer's formatting is preserved when it is pasted somewhere else.